The night before a training session, Tomás, a university IT technician, has to prepare a row of lab machines so that students can follow Anthropic's Eval-Driven Agent Development workshop, an exercise in building an eval for a Claude Managed Agent that generates slide decks. He needs to know what to install and which versions are acceptable.

The workshop lists four requirements:

- Node.js version 22 or higher, from nodejs.org or with `brew install node`
- the `ant` CLI, version 1.6.0 or higher
- any recent Docker, either Docker Desktop or OrbStack
- an Anthropic API key from platform.claude.com/settings/keys

Node.js runs the npm scripts, `ant` creates the cloud environment and agent, and Docker runs the container that renders slides. Tomás can check each machine with three commands:

```bash
node --version    # should be v22.x or higher
ant --version
docker ps         # should not error
```